Transcripts of Claude Managed Agents sessions stay in existence until the developer deletes them, since a session is a stateful resource. A developer checking the retention terms of this beta product will find it marked ineligible for zero data retention, abbreviated ZDR. Only one combination is carved out of that rule, and it needs both conditions at once: the Managed Agents deployment is self-hosted, and it is under Legacy ZDR.